# Code Review: A Sandbox Error Handler for Managed Agents on Amazon Bedrock

This Python function reads parsed `session.error` events from the beta endpoint `GET /anthropic/v1/sessions/{session_id}/events`.

```python
def advise(event):
    err = event["error"]
    where = err["path"].rstrip("/")
    return f"{where}: resend the last message"
```

**Comment 1: `path` can be null.** On `s3_access_denied_error`, which means S3 rejected the sandbox's execution role or the bucket is outside the account that created the session, `path` is the failed entry's `mount_path`, or null when unidentified. An `s3_mount_error`, the type for mount failures with no more specific description, can also arrive with a null `path` when the sandbox is not ready in time. With both errors, no tool runs in the sandbox until it starts successfully.

**Comment 2: never resend.** For `s3_mount_error`, `retry_status` is always `exhausted`. Fix the cause if one exists, then send a new message, which retries the mounts and copies. Accepted messages are kept. If the sandbox stopped while a tool call was running and the retry fails as well, a new session is required.

**Comment 3: `working_directory_error` is different.** Its `path` is the session's `working_directory` (null if unidentified). The directory does not exist, and the user running the session's tools may not create it. Retrying will not help.

```python
def advise(event):
    err = event["error"]
    kind = err.get("type")
    where = err.get("path") or "unknown path"
    if kind == "working_directory_error":
        return f"{where}: new session with another path, or change the sandbox"
    if kind == "s3_mount_error":
        return (f"{where}: fix any cause, send a NEW message; new session if the "
                "sandbox stopped mid-tool-call and the retry fails too")
    if kind == "s3_access_denied_error":
        return f"{where}: check role and bucket account, then send a NEW message"
    return err.get("message")
```